Three address ranges are refused when Anthropic connects to a verdict server: private, loopback, and carrier-grade NAT. A server reachable only inside an office network therefore can't be called. It has to sit on a publicly routable host, answer at an `https://` URL on port 443, and present a certificate that passes validation against the public CA trust store. Meeting all of these conditions is required for an Inference hooks endpoint, a feature limited to Claude Enterprise organizations.